The webinar "Claude in Microsoft Foundry: Tool Integrations in Practice" includes a build of an agent on Claude in Microsoft Foundry hosted on Azure. That agent uses tool search to pick the right tool, searches the web, pulls in a document, calls an external tool through the MCP connector, and returns a result shaped with structured outputs. The build is part of the session's approach of creating workflows from scratch.